A customer of a Claude-based slide-generation tool forwards a screenshot of a completed Anthropic form and asks the account manager to mark the account as upgraded today. The developer wonders whether the screenshot is good enough to change the setting.

It is not. The customer applied for zero data retention (ZDR), which some platforms' end customers apply for from an enrollment link to Anthropic's Verification Portal when Anthropic has told the platform that this is the route. Having applied and having the exemption are separate states.

On Claude Platform, the step before giving ZDR to an end customer who applied is to check that their data retention exemption is `active`. ZDR comes with its own conditions and its own status field. Until that check shows `active`, the tool leaves the account as it is.